A cleanup script at a car-rental company disables cloud keys that look idle and deletes them later. One of the flagged keys turns out to be the one Anthropic uses to encrypt stored data for the company's booking assistant on Claude Platform, and the engineer wants to know what each step would do.

That key is a customer-managed encryption key (CMEK): created in the company's own AWS KMS, Google Cloud KMS, or Azure Key Vault and used by Anthropic to encrypt certain data at rest. Disabling it takes hold within about an hour, after which Anthropic can no longer decrypt the data it protects. Deleting it goes further, because Anthropic can't recover that data. Attaching a different key afterward isn't an option, since an attached key can't be removed or replaced. The engineer excludes this key from the script's disable and delete lists.